# Short-answer exam with marking notes: Claude Messages API

**1. This Python SDK call ends with a prefill, a developer-written final `assistant` message. State the `text`, the output token count and the `stop_reason`.**

```python
anthropic.Anthropic().messages.create(
    model="claude-opus-4-5-20251101",
    max_tokens=1,
    messages=[
        {
            "role": "user",
            "content": "What is Latin for ant? (A) Apoidea, (B) Rhopalocera, (C) Formicidae",
        },
        {"role": "assistant", "content": "The answer is ("},
    ],
)
```

*Marking note:* Claude Opus 4.5 returns `C`, one output token and `max_tokens`. That stop reason is expected here because the request allows a single token. An answer longer than a letter calls for a higher `max_tokens`.

**2. The question goes to `claude-opus-5-6` without a prefill, and the reply fails the application's check for a valid letter. How does `stop_reason` guide the next step?**

*Marking note:* With `max_tokens`, a `text` block might be missing, so the limit goes up and the request is resent. With `refusal`, Claude declined, and another model can be tried. Any remaining value leads to a resend or a reported failure.

**3. A passing reply, `C`, from `claude-opus-5-6` has an empty `thinking` field and 31 output tokens. Is the count wrong?**

*Marking note:* It is correct. The field is empty because no thinking summary was requested, and thinking is charged as output anyway. Full marks require naming a lower effort level as the way to spend fewer tokens.

**4. A long, cached conversation needs a new system instruction from now on. What keeps the cache for earlier content valid?**

*Marking note:* On supported models, add a `"role": "system"` message right behind a user turn and leave it there in every request that follows.